Dana does support engineering and keeps pasting entire log files into Claude Code by accident. She wants oversized messages bounced back before Claude reads them, without losing what she typed.

A Claude Code mod can do this. A mod registers hooks, which are JavaScript event handlers, and `prompt.submit` is the event for a submitted prompt. To stop the prompt, the hook returns `{ drop: 'the reason' }` and never calls `next`, the function that passes the event along.

```javascript
on('prompt.submit', async ($, e, next) => {
  if (e.text.length > 20000) return { drop: 'Too long. Trim the log first.' }
  return next(e)
})
```

Dana gets her text back in the prompt input and sees `Prompt dropped by a hook:` followed by the reason. Some prompts still go through, for example when the drop comes after `next(e)`, when the hook fails, or for the `/command` of a skill with `context: fork`.